Sketching a game studio's localization pipeline, a developer drew an org chart: a director agent, a manager agent per language, and translators under each manager. Saving the director returned a 400 error.

Claude Managed Agents (beta) allows delegation to only one level of agents. An agent hands work out through its `multiagent` block, and the saved agents it may use are named in `subagents.predefined_agents` (direct delegation) or `workflows.predefined_agents` (background workflow runs). Listing an agent that itself has `multiagent` set, in either list, fails the create or update request with a 400 validation error.

Each language manager had its own `multiagent` block, which caused the rejection. The studio can flatten the chart: the director keeps `multiagent` and lists the translator agents directly, and none of those translators has `multiagent` set.